**A blog post I bookmarked says Opus 4.7 has a fast mode. Can I still set that on a Claude Managed Agents agent?**

No, that post is out of date. Fast mode has been removed for Opus 4.7 and also for Opus 4.8, and sending `speed: "fast"` with either model returns an error. Moving from 4.7 to 4.8 won't help.

To stay on one of those models, take `speed: "fast"` out of the `model` config. To get fast mode in Managed Agents (beta), switch to a model that has it: Claude Opus 5.5 on the Claude API or on Claude Models on Google Cloud (Anthropic managed), or Claude Opus 5 on the Claude API only.

```
{id: "claude-opus-5-5", speed: "fast"}
```